**I set `deletion_protection = false` on a Claude Tag channel and changed its `slack` IDs in the same commit. The plan still fails. Is that a bug?**

It's expected behavior. Anthropic's Terraform provider reads `deletion_protection` from state, not from your configuration. Until an apply has recorded `false` in state, the provider still sees the channel as protected, so one apply can't both switch protection off and remove the channel. Changing `slack` removes the old channel.

Split the work. First apply this change on `anthropic_beta_claude_tag_slack_channel` with `slack` untouched:

```hcl
deletion_protection = false
```

Make the change that removes the channel in a later apply. Claude Tag is a beta for Claude Enterprise organizations only.